**Preparing the Entra app registration for Claude Code's browser sign-in**

Letting Claude Code in the terminal sign in through a browser on a connection that uses the Entra broker begins with a change in Microsoft Entra. Open the app registration whose client ID appears on the **Connection** page and register a redirect URI under **Mobile and desktop applications**. Should the portal reject it, enter it in the app manifest as a public client (mobile and desktop) redirect URI. Use the `localhost` form if **Redirect host** is `localhost`; otherwise the address is:

```
http://127.0.0.1/gateway-sign-in/callback
```